A crossword-publishing app starts its puzzle-checking agent by hand, and the developer wants to know what must be gathered before the job can run by itself each night.

A scheduled deployment in Claude Managed Agents (beta header `managed-agents-2026-04-01`) bundles everything a session needs: the agent, the environment, and optionally files, GitHub repositories, memory stores or vaults. Two additions make it recur. The `schedule` says when to fire, and `initial_events` holds the events that kick off each run. The fields `agent` and `environment_id` are required, and they take the same shapes as in `sessions.create`, so the values already in use carry over.

```python
deployment = client.beta.deployments.create(
    name="Nightly puzzle check",
    agent=agent.id,
    environment_id=environment.id,
    async_tools={"type": "enabled"},
    initial_events=[
        {
            "type": "user.message",
            "content": [{"type": "text", "text": "Look over tomorrow's clues."}],
        },
    ],
    schedule={
        "type": "cron",
        "expression": "0 22 * * *",
        "timezone": "America/New_York",
    },
)
```

This Python SDK call sets the beta header automatically.